**Stopping a noisy recurring Claude post in Slack**

When a recurring post from Claude Tag has become noise in a Slack channel, nobody has to track down an admin to end it. Every channel member is able to disable a scheduled job, also called a routine. The request should identify the job so that Claude knows which one is meant. For a digest that posts each day, the message is `@Claude disable the daily digest job.`